**Does switching a workspace back to Anthropic-managed storage affect its EFS status?**

*Newish admin here. I figured storage was just one toggle and Enterprise Frontier Safeguards was another, independent one.*

They aren't independent. Customer-owned storage, a bucket in your own cloud account, is a requirement of Enterprise Frontier Safeguards (EFS, in beta). Once a workspace stops using it, that workspace leaves EFS.

The reason lies in what EFS is: Zero Data Retention, where Anthropic doesn't retain your prompts and responses and Sealed Safety Data (encrypted prompts, responses and model reasoning) is written to storage that you own. On Anthropic-managed storage, Anthropic stores encrypted copies of the workspace's prompts and responses, so a workspace there isn't on EFS.